**Search patterns that find broken call sites after a Claude API upgrade**

A text search catches several of the breaking changes in the Anthropic SDKs and the `ant` CLI that use API version `2026-10-21`. Each pattern below comes with its replacement.

**`getResource(` and five `RequestOptions` getters in Java.** Anthropic Java SDK v3 renamed six getters by dropping `get`, and each new method returns an `Optional`. Search for `getResource`, `getResponseValidation`, `getTimeout`, `getFollowRedirects`, `getFallbackState`, and `getOpenTelemetry`. The first belongs to `FoundryBackend` and becomes `resource()`. The other five belong to `RequestOptions` and become `responseValidation()`, `timeout()`, `followRedirects()`, `fallbackState()`, and `openTelemetry()`.

```java
// v2
String resource = backend.getResource();
// v3
Optional<String> resource = backend.resource();
```

**`DefaultVersion` in Go.** The Go SDK release for `2026-10-21` has neither `vertex.DefaultVersion` nor `bedrock.DefaultVersion`, so every reference to them has to go. Check build images in the same pass, because that release requires Go 1.25 or later.

**`Type.GetString()` in C#.** A union class, such as `ContentBlock`, holds one of several variants. In C# SDK v13, compare its `Type` with an enum member through `Value()`:

```csharp
// v12
if (block.Type.GetString() == "tool_use") { }
// v13
if (block.Type.Value() == ContentBlockType.ToolUse) { }
```

Where the code needs text, `block.Type.Raw()` returns the string, even one that the installed SDK version has no enum member for.

**`--api-key ` and `--auth-token ` in shell scripts.** Include the trailing space so that the supported `--api-key-stdin` and `--auth-token-stdin` flags don't match. Version 2.0.0 of `ant` removed the two value-taking flags, since a secret typed on the command line shows up in shell history and process listings. They had printed a deprecation warning since v1.27.0, and a command that still passes one now stops with `flag provided but not defined`.